The thinking type, the thinking budget and the top-level effort are three Claude API settings that belong to the prompt itself, so a new value for any of them changes what is cached. The exact damage varies by setting and by model, and some parts of the prompt cache may survive. The planning rule is simpler than those details: treat a change to `thinking.type`, `budget_tokens` or top-level effort between requests as invalidating the entire cache.